Hana runs a platform team whose developers reach Claude through Amazon Bedrock, and she notices that new interactive Claude Code sessions on Claude Opus 4.6 now open in a different permission mode than they used to. The explanation is Claude Code 2.1.328. That release added auto mode for Claude Opus 4.6 and Sonnet 4.6 on Amazon Bedrock, Google Cloud's Agent Platform, Microsoft Foundry and the Claude apps gateway. An interactive session that has no permission mode set begins in auto mode there.

The same release changed two more things for those two models on third-party providers: plan mode now uses auto mode, and Bash prompts now offer it, matching what newer models already did. If Hana wants neither of those, the `disableAutoMode` setting turns both off.